Carrying progress and client-specific instructions from one run to the next is a feature claimed by a Xero plugin in the Claude marketplace. The team can review that progress and use it again, while the work itself spans the firm's authorized Xero clients through reusable checklists and context particular to each client. These claims come from the listing for Meridian Connector for Xero.